**Choosing between the catalog you have and the one in the instructions**

A mobile developer named Obinna copied an install command from a teammate's notes. It pointed at a different repository from the one he had set up months ago, and Claude Code replied `Marketplace "<name>" is already added from a different source`.

A marketplace is a catalog of Claude Code plugins. The command's `--marketplace <source>` option fetched one with the same name as his existing marketplace, so Claude Code kept the existing one and installed nothing. Obinna has two ways forward.

To stay with the marketplace he already added, he installs from it by name in a session:

```text
/plugin install <plugin>@<name>
```

To switch to the new source, he removes the existing marketplace and then retries the install:

```text
/plugin marketplace remove <name>
```